A 5-minute preflight and debugging checklist for Zoom Rivet work is kept in `RUNBOOK.md`, inside the Zoom plugin's `rivet-sdk` skill for Claude. Neighboring questions go to other skills in the plugin. Grant selection and OAuth architecture lead to `oauth`. Request payload details and API endpoint semantics lead to `rest-api`. Team Chat app cards, command and bot UX lead to `team-chat`. BYOS context and behavior specific to the Video SDK API lead to `video-sdk`.